**Q: I run an online store's support tech, and I'm curious what growing an agent setup looks like stage by stage. Is there an example?**

Anthropic's "Building Effective AI Agents" guide traces an e-commerce platform, which it does not name, through five phases:

1. A single agent handles customer inquiries, proving value.
2. A routing pattern separates order status, product questions and complaints.
3. Specialized agents take each category, with shared context.
4. A multi-agent system coordinates inventory, payment and shipping.
5. Evaluator agents, which assess output and give feedback, are added for quality assurance and continuous improvement.

The guide uses this progression to show an architecture evolving along with a business's needs.